**My Zoom app signs users in with a device code because the device has no browser. What do I do when the access token runs out?**

Refresh it exactly as you would in Zoom's User Authorization flow. The zoom-oauth skill in the partner-built Zoom plugin (anthropics/knowledge-work-plugins) says Device Authorization refresh is the same, which means using the `refresh_token` grant:

```bash
POST https://zoom.us/oauth/token?grant_type=refresh_token&refresh_token={REFRESH_TOKEN}

Headers:
Authorization: Basic {Base64(ClientID:ClientSecret)}
```

Always use the latest refresh token for the next request. If the refresh token itself has expired, the app restarts the device flow from Step 1: it requests a new device code from `https://zoom.us/oauth/devicecode`, and the user authorizes the app again.